Rosa runs the platform team at a logistics company. Her developers' agent sessions reach an internal Git server and a ticket system, and she wants one kind of call refused outright and another given a canned reply. Her first plan was one script per service.

Claude Code's self-hosted Agent Proxy handles this with a request hook, and there is only one. The hook is an optional executable named `request`, placed in the folder that the `SELF_HOSTED_AGENT_PROXY_HOOKS_DIR` environment variable names. It can be a program, or a script whose interpreter is on the proxy's machine. It runs before Anthropic checks the request, and it can block the request or answer it. Rosa therefore puts the Git rule and the ticket rule in the same `request` file and selects between them by the request's host.